When an application would rather get an answer at normal speed than wait for Claude fast mode capacity, it needs to learn about the rate limit at once. The Anthropic SDK would otherwise pause and retry by itself, which `max_retries=0` on the initial fast call prevents. Dropping `speed: "fast"` from the repeated Claude API request completes the fallback to standard speed, as this Python code for Claude Opus 5.5 shows:

```python
client = anthropic.Anthropic()
messages = [{"role": "user", "content": "Review this function"}]

try:
    response = client.with_options(max_retries=0).messages.create(
        model="claude-opus-5-5", max_tokens=1024, speed="fast", messages=messages
    )
except anthropic.RateLimitError:
    response = client.messages.create(
        model="claude-opus-5-5", max_tokens=1024, messages=messages
    )
```